**Q: Great news, I followed the Claude Academy Bedrock eval example and every single test scored 10! So my prompt is perfect, right?**

No. In the first version of the Python evaluation pipeline in the course "Claude with Amazon Bedrock", the score is hardcoded:

```python
def run_test_case(test_case):
    output = run_prompt(test_case)
    # TODO - Grading
    score = 10
    return {"output": output, "test_case": test_case, "score": score}
```

Here `run_prompt` returns Claude's output for the test case, and every response gets 10 whatever it says. The placeholder lets you test the overall pipeline structure before real grading logic exists. It does not measure whether Claude's outputs are correct. For that you need the next step: building graders that actually evaluate each output.